**WAF and bot-management rules during `mcp-publisher login http`**

WAF (web application firewall), bot-management and "under attack" rules are among the usual reasons that `mcp-publisher login http` fails against the official MCP Registry (in preview). Such rules challenge or block clients that are not browsers, and the Registry's fetch of the verification file is a plain HTTPS request from cloud infrastructure. The remedy has three steps: let plain HTTPS clients through for `/.well-known/mcp-registry-auth`, make sure that path is served with no redirects, and run the login again.